**How to earn and share the completion badge for AI Fluency for Builders**

The Claude Academy course AI Fluency for Builders awards a completion badge, and passing its final quiz is what earns it. These steps lead from review to a link that another person can check.

1. **Review the quiz topics.** Go back over the 4D Framework and the builder's toolkit as the course presents them. Then revisit the material on using AI to write product requirements (statements of what a product should do) and acceptance tests (checks that the work meets those statements). Finish with the material on evaluating what AI produces.
2. **Take the quiz and score at least 80%.** The passing range starts at 80% and includes every higher score. A result below 80% does not pass.
3. **Look in your account.** After a pass, the completion badge is added to your account, and that is where you can view it.
4. **Share the verifiable link.** The badge comes with the option to share a verifiable link. Send that link when a colleague or manager asks whether you completed AI Fluency for Builders.

The order matters because the badge depends on the quiz result. It is added once you pass, so the viewing and sharing steps follow a score of 80% or higher.